An IT administrator who wants users to see a **Sign in with AWS** page the first time they open Claude Desktop on 3P with Amazon Bedrock needs to enable in-app AWS sign-in. This approach suits a broad rollout to people who have no AWS tooling on their devices. The switch is the managed configuration itself: the page appears when every one of the four `inferenceBedrockSso*` keys has a value. With one, two or three of the keys present, the feature stays off.